**Earlier models and the Manual mode review**

The Claude 3 models (including 3.5 and 3.7), Claude Opus 4 and 4.1, and Claude Sonnet 4 and 4.5 are the earlier models for the Manual mode review in Claude Desktop 19.39161.1 or later, including on Amazon Bedrock Mantle. On these models, Claude's main conversation in the Claude tab doesn't ask the provider to review shell commands and sends no session details for it, so `builtinToolPolicy` decides on every command.